**`@anthropic-ai/claude-agent-sdk` session management**

`@anthropic-ai/claude-agent-sdk` is the TypeScript package of the Claude Agent SDK. It has the same session management API as the Python SDK, the set of functions for working with conversation transcripts stored on disk. The names follow camelCase instead of snake_case. For example, Python's `list_sessions()` is `listSessions` in TypeScript, and Python's `fork_session()` is `forkSession`. A session browser designed around the Python functions can be built with the matching TypeScript ones.